**"No active alerts" is not an error in the Go MCP weather server**

A US state with no current weather alerts is a valid answer, and the Model Context Protocol (MCP) tutorial's weather server, built with the MCP Go SDK, treats it that way: it replies "No active alerts for this state." and does not set `IsError`. The error flag appears only when the National Weather Service request itself fails, as shown below. Both paths belong to the `get_alerts` tool.

```go
alertsData, err := makeNWSRequest[AlertsResponse](ctx, alertsURL)
if err != nil {
	return &mcp.CallToolResult{
		Content: []mcp.Content{
			&mcp.TextContent{Text: "Unable to fetch alerts."},
		},
		IsError: true,
	}, nil, nil
}
```

Here `makeNWSRequest` is the server's helper for calling the weather API.